**Before Claude sends anything down our MCP tunnel, who checks that the proxy on the other end is really ours? And whose problem is the certificate afterward?**

Anthropic does the checking, and your organization does the upkeep. On a Claude Enterprise MCP tunnel, the proxy in your network presents a server certificate. Anthropic validates that certificate against your certificate authority (CA) before any request goes to the proxy, using the tunnel's CA certificates that aren't revoked or expired. A tunnel with no CA certificate gets no connection.

The material behind that check is yours to look after. The TLS private keys of the CA and the server certificate stay with you, and you secure them with your secrets-management controls. Replacing the server certificate and the CA in time also falls to your organization.